**I save the resumption token to a database so a worker can finish the job later. Could someone looking at that row see what Claude wrote?**

Not from the token. In Resumable Messages, the Claude API beta that continues a paused response in a later request, the resumption token is opaque, and whoever holds it can't read the output in it. That includes your own application, so treat it as a value that you store and send back.

To resume later, the worker also needs the request, the complete blocks and the latest `container` ID if there is one. The token expires after 24 hours. If you want the unfinished text, read it from `incomplete_content` or the stream events, and don't show it when the stop is a `refusal`.